The Salesforce in Claude beta, as announced on September 15, 2026, is on all paid Claude plans. A paid plan is not the only condition: the beta is for organizations that Salesforce approves through its beta sign-up. Salesforce in Claude is a plugin built with Salesforce that brings a seller's accounts, opportunities, and pipeline into Claude.